A computer use integration on Amazon Bedrock that works with Claude Haiku 5.5 or Claude Sonnet 5.5 can fail with a 400 error once it switches to Claude Sonnet 5.6. Those models accept `computer_20251124` on Bedrock, while Claude Sonnet 5.6 refuses that version along with all other earlier computer use tool versions. The request has to use the toolset `computer_toolset_20260801` instead.